**Does auto-delete trigger WorktreeRemove in Claude Desktop SSH sessions?**

No. Automatic deletion in Claude Desktop doesn't run the remote host's `WorktreeRemove` hook, the hook that can delete a folder created by the host's `WorktreeCreate` hook.

The hook runs on a user's action. One trigger is a user deleting an SSH remote session that works in such a folder, in Claude Desktop 19.28495.1 or later, unless the folder is a Git worktree with uncommitted changes. The other is a user clicking **Delete folder** and confirming for an archived session, in Claude Desktop 19.39161.0 or later, on installs without the Enterprise Admin Console.